# What a Docker Compose MCP tunnel in Claude Enterprise needs before deployment

Setting up an MCP tunnel in Claude Enterprise means creating a tunnel in claude.ai, deploying the tunnel stack on your own host, and adding your MCP servers as connectors. Two roles share that work. An engineer deploys the stack on a Linux host and runs the commands in bash or zsh. An Owner, meaning either an Owner or a Primary Owner, handles the steps in claude.ai. Docker Compose is the route for a Linux host, and Kubernetes deployments use Helm instead.

**The host.** The engineer needs a Linux host or VM with Docker Compose 2.24 or later, a user who has access to Docker and `sudo`, cosign 3 or later, and OpenSSL 3.

**The organization.** Access to MCP tunnels is something you request from your Anthropic account team. The organization must also be on the Enterprise plan, have an Owner, and be located in a supported region. API key creation has to be turned on, since an Owner can't create the tunnel's tokens otherwise.

**The network.** The firewall must allow DNS, along with outbound connections on TCP 443 to the required hostnames. An organization with an IP allowlist needs an Owner to add the egress address of the deployment or of its forward proxy. Where the network has a forward proxy, its setup comes first.

**The MCP servers.** Each server that the tunnel reaches must meet three conditions: it uses the Streamable HTTP transport, it requires OAuth, and it fits the limits for MCP servers.

Several of these items are outside the engineer's control. Tunnel access comes through the account team, while the allowlist entry and the tokens come from an Owner.